A hobbyist runs a trivia bot for her film club on Claude Haiku 4.5. Members complain that it stumbles on movies released in the autumn of 2025, and she wants a pinned message that says which release dates are risky to ask about.

The date for that message is the model's knowledge cutoff, the point up to which its training data extends. Claude Haiku 4.5 was trained on data up until July 2025. It may not be aware of events or information from after that month, and questions about more recent events may get inaccurate answers. Her message can read: "This bot uses Claude Haiku 4.5, trained on data up until July 2025. Double-check anything about later films." If she later rebuilds the bot on Claude Haiku 5.5, the date changes, since that model was trained on data up until June 2026.